**A test failed at minute two of four. Can Claude hear about it early?**

*I thought a call gets one "running" placeholder and then one final answer, with nothing between.*

There can be results in between. With async tools on the Claude Messages API, a late `tool_result` may itself keep `status: "running"`, which sends output while the work continues. Use the `tool_use_id` of the original call and put the block in your next `user` message:

```json
{
  "type": "tool_result",
  "tool_use_id": "toolu_01",
  "content": "Job 12: 120 of 228 tests done so far. FAILED test_login",
  "status": "running"
}
```

The call stays open after this update, and you still end it with a final result. Two results for one call need a response from Claude between them.